**I'm not a researcher. I just export analytics and write status docs. Is having Claude chart a CSV only useful for academic surveys?**

No. The approach works on any data that you're about to write about. Results ahead of a report qualify, and so do exported analytics ahead of a status doc. Upload the CSV to Claude on web or desktop at claude.ai, ask for a chart such as a correlation matrix of your variables, and add "flag anything that surprises you" so that Claude tells you which cells deserve attention. Verify those flags before they go into your doc, because a striking pattern may be real, a confound, or a quirk of the sample.